A PDF that is mostly text, laid out simply in a single column, and free of tables, charts, and scanned pages needing interpretation is the kind of file for which the makers of LlamaParse offer an open-source parser. Their Claude marketplace listing says the parser works well under those conditions. Its name is LiteParse, and it shows up in `parseWithLiteParse`, one of the tools in the LlamaParse plugin for Claude.